Preparing a report on a tax-filing helper, an analyst averages the wait before the first word across all turns and throws out the calls that had to be repeated. The helper recently began sending only new messages on later turns.

That average misjudges a Claude API message thread. A thread moves time to first token (TTFT) only on calls after a conversation's first, so TTFT should be read over those calls. Failed continues (later calls that couldn't go on in the thread) and retries are counted in. A failed continue resends the whole conversation, which is slower than having no thread, so dropping those calls flatters the result.

The report should also show request bytes per call beside TTFT. Bytes vary far less than seconds, which depend on things like traffic load, time of day and the network.